A logistics analyst named Tom wants to check his spreadsheet-handling Agent Skill, but his notes are just a list of things he typed and a vague memory of which replies looked right. He needs a fixed shape for each check.

In Agent Skills evals (structured evaluations of a skill's output), that shape is the test case, and it has three parts. The prompt is a realistic user message, the kind of thing someone would actually type. The expected output is a human-readable description of what success looks like. Input files are optional and cover whatever files the skill needs to work with.

Tom could write the prompt "find the top 3 months by revenue and make a bar chart", describe success as a chart with labeled axes and values, and attach a sales CSV. A case that needs no files simply has the first two parts.